**Exchange it on arrival and keep no copy**

When a user finishes authorizing a Zoom app and a temporary code reaches the app, the right move is to trade it for tokens at once. Caching the value, writing it to storage or postponing the exchange are all listed as things not to do. The value in question is the OAuth authorization code, which works a single time. That handling advice comes from the token-lifecycle guide in the OAuth skill of the partner-built Zoom plugin, hosted in anthropics/knowledge-work-plugins.